**The three tools of the Claude Academy reminder project**

The reminder project in Claude Academy's "Building with the Claude API" course builds three separate custom tools, each matched to one limitation:

- **Get the current date time** addresses Claude's limited time awareness.
- **Add duration to date time** addresses unreliable date calculation.
- **Set a reminder** addresses the lack of a built-in reminder mechanism.

A custom tool is a capability that the developer implements for Claude to call. The course puts the overall goal, handling a reminder request such as "a week from Thursday," at 3 to 4 custom tools.